**Q: I heard that claude-tag-oncall draws trends instead of describing them in paragraphs. Is that so across the whole plugin?**

Yes. Throughout claude-tag-oncall, Anthropic's oncall plugin for @Claude in Slack, trends are shown as charts rather than prose. The convention is visible in the formats of two skills. A situation report from `incident-sitrep`, posted while an incident is live, includes one chart along with its TL;DR and impact. The one-screen summary from `incident-postmortem`, written after the incident is over, also includes one chart next to the timeline, fix and follow-ups.